# Briefing: The Video SDK Linux 5-Minute Preflight Runbook

Anthropic's knowledge-work-plugins GitHub repository contains a partner-built Zoom plugin, a Claude plugin for planning, building and debugging Zoom integrations. One of its files, `skills/video-sdk/linux/RUNBOOK.md`, holds the Video SDK Linux 5-Minute Preflight Runbook.

**Purpose.** The runbook is meant to be used before deep debugging of a Zoom Video SDK integration on Linux.

**Status.** It describes itself as an operational convention that is recommended. It is not a required skill file, and the entrypoint of the skill is `SKILL.md`.

**Contents.** Eight numbered parts run in this order:

1. Integration surface
2. Required credentials
3. Lifecycle order
4. Event/state handling
5. Cleanup and upgrade posture
6. Quick probes
7. Fast decision tree
8. Source checkpoints

**Starting point.** The first part establishes which Zoom product is in use. The developer confirms that the app is a Video SDK custom session flow for Linux and not a Meeting SDK integration, then verifies that UI and state are driven by session events and not by meeting semantics. Wrapper platforms carry an extra requirement, because they need JS/native bridge synchronization checks.

**Caution on names.** The runbook warns that SDK and API names "can drift by version" and tells developers to validate current names against the docs or raw-docs before release. Its last part lists where to look. The official docs are https://developers.zoom.us/docs/video-sdk/linux/ and https://marketplacefront.zoom.us/sdk/custom/linux/, and the raw docs in the repo are `raw-docs/developers.zoom.us/docs/video-sdk/linux/` and `raw-docs/marketplacefront.zoom.us/sdk/video-sdk/linux/`.